`aws-external-anthropic:CreateWorkspace` and `aws-external-anthropic:ListWorkspaces` are account-scoped IAM actions on Claude Platform on AWS. Specifying a workspace ARN as their resource has no effect, so grant them with `Resource: "*"`:

```json
{
  "Effect": "Allow",
  "Action": [
    "aws-external-anthropic:CreateWorkspace",
    "aws-external-anthropic:ListWorkspaces"
  ],
  "Resource": "*"
}
```

A service account whose inference permissions are limited to one workspace ARN, and which also needs to enumerate workspaces, should get a separate `Allow` statement for `ListWorkspaces` with the wildcard resource.